A database administrator has built a local MCP server that creates its set of tools at startup, based on whichever tables it finds. She cannot write them out in advance, and she wonders whether leaving them unlisted in the package description will stop them from working.

It will not. In the v0.4 manifest for MCPB, the format that bundles a local server with its runtime, `tools` and `prompts` are optional declarative lists meant for marketplace display. They are not enforced at runtime, so they neither grant nor restrict what the server offers.

For her case the schema has a flag. Setting `tools_generated` to `true` indicates that the tools are dynamic and can't be listed statically, and `prompts_generated` does the same for prompts:

```json
"tools_generated": true
```